**Computer toolset `confirm` has no view of the screen**

On Claude's beta computer toolset, `confirm` is handed the tool and its input, and the screen isn't included. The tool's name is `context.member` in the Python SDK and `ctx.member` in the TypeScript SDK. For a `left_click`, the callable learns which point was chosen but can't tell what clicking there does. Pick the tools that need approval based on the applications Claude can reach on the desktop.